**The `refusing to apply` message**

`refusing to apply` is a message that the `ant apply` command can print while provisioning resources. It means that a resource was changed or archived in the Console. A `--force` flag exists, but it is not meant to be the first response: the CLAUDE.md of the Linear × Claude Managed Agents quickstart tells Claude to show the user the reason for the refusal before reaching for `--force`.